**Who attaches a customer-managed key, and where**

*Q: CMEK on Claude Platform: set once per org? Can any developer do it?*

No to both. A customer-managed key (CMEK) is the encryption key you keep in your own key management service, and you attach it workspace by workspace in the Claude Console. If three workspaces should use the key, you attach it three times, once to each. The person attaching it must be an Organization Admin. One platform differs on the role: on Claude Models on Google Cloud (Anthropic managed), `roles/claude.admin` is required instead of Organization Admin. Your organization also has to have access to customer-managed keys before the admin can attach one.